To save setup time, a backend developer is about to let an AI coding assistant use the same never-expiring cloud key she uses for everything. Anthropic's "The enterprise guide to securing coding agents" (November 23, 2026) gives two warnings that apply. "Anything an agent can read, it can leak," it says, and that includes credentials like a long-lived AWS access key or GitHub token. Likewise, anything the agent can do, a compromised or overeager agent can misuse, so the danger doesn't depend on an attacker being involved. The guide's recommendation is that an agent's credentials should be short-lived and scoped to the task or job, not to the developer's full access. In her case, that means issuing a temporary credential limited to the job at hand.